**Q: Slack plugin for Claude Code: how many slash commands, and what are they?**

Five. The Slack plugin, found under `partner-built/slack` in Anthropic's knowledge-work-plugins repository, provides these commands:

- `/slack:summarize-channel <channel-name>` summarizes recent activity in one channel.
- `/slack:find-discussions <topic>` finds discussions about a topic across channels.
- `/slack:draft-announcement <topic>` drafts a well-formatted announcement and saves it as a draft.
- `/slack:standup` generates a standup update from your recent Slack activity.
- `/slack:channel-digest <channel1, channel2, ...>` gives a digest of recent activity across multiple channels.

Every name begins with the `/slack:` prefix. Four of the five commands take an argument, and `/slack:standup` is the one that takes none.